**Q: How do I tell Claude through the API that I want a spreadsheet back? Python.**

Attach Claude's Excel Skill, whose `skill_id` is `xlsx`, to the request along with your prompt. The Claude Cookbook notebook "Claude Skills for financial applications" (October 15, 2025) does it with its own helper function, using Anthropic Python SDK 2.0.0 or later:

```python
excel_response, excel_results = create_skills_message(
    client,
    financial_dashboard_prompt,
    [{"type": "anthropic", "skill_id": "xlsx", "version": "latest"}],
    prefix="financial_dashboard_",
)
```

`prefix` is the prefix for the downloaded files. Inside the helper, the skill list goes into the `container` parameter of a beta request:

```python
response = client.beta.messages.create(
    model=MODEL,  # "claude-sonnet-5-5"
    max_tokens=4096,
    container={"skills": skills},
    tools=[{"type": "code_execution_20250825", "name": "code_execution"}],
    messages=[{"role": "user", "content": prompt}],
    betas=[
        "code-execution-2025-08-25",
        "files-api-2025-04-14",
        "skills-2025-10-02",
    ],
)
```